**`/context` and `/mcp disable` in Claude Code**

`/context` shows a breakdown of what is consuming Claude Code's context window: system prompt, tools, memory files, and messages. It tells you where to cut when you hit `Prompt is too long`. For tools, disable the MCP servers you are not using, which removes their tool definitions from context:

```text
/mcp disable <name>
```

For memory, trim large `CLAUDE.md` files, or move their instructions into path-scoped rules, which load only when relevant.